**Is there something built in that flags agent sessions that went wrong?**

*We host Claude Managed Agents ourselves and run inference through Amazon Bedrock. Can the server look through what our agents did and point out dangerous behavior, or does that need the Claude API?*

Bedrock is fine. The feature you want is risk detection, which is part of self-hosted Claude Managed Agents. You select the agents to watch, and each check goes through those agents' sessions from the last 28 days and flags the risky ones.

Four inference providers work with it: the Claude API, Amazon Bedrock, Claude Models on Google Cloud (Google managed), and Microsoft Foundry. Agents that you haven't selected fall outside the check, and so do sessions older than 28 days.